`coordinate` is a field used by actions such as `scroll` and `mouse_move` in the Claude Messages API computer toolset. It is an array of exactly two numbers, (x, y), where x counts pixels from the left edge and y counts pixels from the top edge. For `scroll` the field is optional, and for `mouse_move` it is not marked optional. This `mouse_move` input points 300 pixels from the left and 150 from the top:

```json
{
  "coordinate": [300, 150]
}
```